**`environment_update_disabled`**

`environment_update_disabled` is an error code returned with HTTP status 403 by the Claude API's beta Update Environment method, `POST /v1/environments/{environment_id}`. It signals that Anthropic has turned off updating environments for the organization making the request. The restriction concerns updates: existing environments still work as they are. The code is found in the response body at `error.details.error_code`.